**Lowering the thinking budget depends on the kind of model**

To cut extended thinking costs in Claude Code, first work out whether your model uses adaptive reasoning or a fixed thinking budget. An adaptive-reasoning model disregards any nonzero budget, which leaves effort levels as the way to adjust it. A fixed-budget model does respect a smaller number, and you supply it through an environment variable named `MAX_THINKING_TOKENS`, for example:

```bash
MAX_THINKING_TOKENS=8000
```